# Case study: how a claim reaches a `/deep-research` report in Claude Code

`/deep-research <question>` is the dynamic workflow built into Claude Code, meaning a script that orchestrates many subagents in the background. It depends on the WebSearch tool being available, and Pro users need dynamic workflows turned on in `/config`. Consider a developer who enters:

```text
/deep-research What changed in the Node.js permission model between v20 and v22?
```

Claude Code first asks whether to allow the workflow. The form of that prompt varies with the permission mode, and choosing **Yes** lets the run proceed.

The workflow fans out web searches across several angles of the question. It fetches the sources it finds, cross-checks them, and votes on each claim. A claim can end up in one of three states:

- **It survives cross-checking.** The report includes it and cites the sources it came from.
- **It fails cross-checking.** The claim is filtered out before the developer sees the report.
- **It cannot be checked.** When the verifier agents are unable to check a claim, for example after a rate limit or an API error, the report lists it as unverified and does not count it as refuted.

The developer receives one cited report at the end of the run.

Checking of this kind is possible because a workflow keeps its plan in code, where a quality pattern can be applied repeatably. A workflow script can have independent agents adversarially review each other's findings ahead of reporting, or produce a plan from several angles and compare the versions. Such patterns make the result more trustworthy than a single pass.